**The smallest valid `github_repository` resource, and what the defaults fill in**

In Claude Managed Agents (beta), a session can mount a GitHub repository into its sandbox through an entry in the session's `resources` list. Just two fields are mandatory, shown here as a Python dictionary:

```python
{
    "type": "github_repository",
    "url": "https://github.com/acme/billing",
}
```

The `type` has one accepted value, `"github_repository"`. The `url` is stricter than what Git itself accepts. It must be the HTTPS address in the shape `https://github.com/<owner>/<repo>`, with no `.git` at the end. An address copied for SSH, or any other form, is rejected with an `invalid_request_error`.

Three fields can be left out: `authorization_token`, `mount_path` and `checkout`. Two of them have defaults.

- **Location.** `mount_path` names the directory under `/workspace` that receives the clone. When omitted it becomes `/workspace/<repo-name>`, so the entry above lands in `/workspace/billing`.
- **Revision.** `checkout` picks what is checked out. When omitted, the repository's default branch is used. To choose something else, give a branch as `{"type": "branch", "name": "main"}` or a commit as `{"type": "commit", "sha": "..."}`.

`authorization_token` has no default, and a private repository cannot be cloned without it.

An entry that overrides both defaults looks like this:

```python
{
    "type": "github_repository",
    "url": "https://github.com/acme/billing",
    "mount_path": "/workspace/src",
    "checkout": {"type": "branch", "name": "develop"},
    "authorization_token": "ghp_your_github_token",
}
```

Managed Agents caches GitHub repositories. Once `acme/billing` has been mounted, future sessions that use it start faster.